Once published, an artifact outlasts the project whose session produced it. Say a session in a claude.ai project (new projects experience) published an artifact last week, and the project is deleted today. The artifact is still there, even though the delete returned 200. Claude Enterprise organizations should expect this from the Compliance API's Delete project endpoint, which does not remove artifacts that the project's sessions published.